The `renames` map is a field in a Claude Code marketplace file (`.claude-plugin/marketplace.json`, the catalog that lists plugins). It migrates existing installs when a published plugin's `name` changes. Without it, those installs, which are recorded under the old name, fail with `Plugin "<name>" not found in marketplace`. Use it only when a rename is unavoidable; a different label for users calls for changing `displayName` in `plugin.json`.